"Revenue was strong this quarter" is all a finance student has written for the opening paragraph of his stock pitch update, and he wonders what a fuller version would contain.

A model answer appears in the earnings-analysis skill's report template in Anthropic's anthropics/financial-services repository. The sample results bullet on page 1 begins, with placeholders:

```
Q[X] revenue of $X.XB exceeded our $X.XB estimate by X% and consensus by X%,
driven primarily by [specific driver].
```

That sentence measures quarterly revenue against two benchmarks, the firm's own estimate and consensus, and names the specific driver. The paragraph then gives year-over-year growth by segment against the estimates. It notes which products or initiatives management highlighted as growth drivers. It closes by tying the beat to the investment thesis: "The beat demonstrates [thesis point], reinforcing our positive view."